**Five mistaken beliefs about running Agent Skills across an enterprise**

On Claude Platform, an Agent Skill is a directory holding a `SKILL.md` file plus any bundled scripts or resources that guide Claude through a workflow. Each belief below leads to a deployment problem.

*"A request can carry as many Skills as we have."* A Claude API request supports a maximum of 20 Skills. A role that needs more has two paths: combine narrow Skills into broader ones, or send requests to different Skill sets depending on the type of task.

*"Anything under 20 is safe."* The cap is only the hard limit. Every loaded Skill puts its metadata, meaning its name and description, into the system prompt, where it competes for attention with the rest. When too many are active, Claude might choose the wrong Skill or miss a relevant one altogether. The general guideline is to keep the simultaneous count low enough for recall to stay reliable.

*"One broad Skill per department is the efficient way to begin."* The recommended order runs the other way. Teams start with narrow Skills tied to specific workflows, and related ones are consolidated into role-based bundles later, once patterns show up across the organization.

*"The author knows the Skill best, so the author can sign off on it."* Separation of duties rules this out: authors should not be their own reviewers. Approval also requires a security review against the review checklist and an evaluation suite, and the author is expected to have followed Skill authoring best practices.

*"The Skills API will tell us which Skills get used."* Usage analytics are not currently available through the Skills API. To see which Skills are included in requests, the application has to log that information itself.